**Q: If I connect Darwinbox to Claude, does Claude get broader access than I have, so it could show me records I normally can't open?**

No. According to the Darwinbox listing in the Claude marketplace, every action through Darwinbox's MCP server runs as the signed-in user, with that user's existing Darwinbox role permissions. As the listing puts it, "people only see and change what they already can in Darwinbox." The limit applies to both reading and writing. If your role can't view a record in Darwinbox, you won't see it through Claude, and if your role can't change something there, Claude can't change it on your behalf.